# Design note: distributing Claude Code environment variables across an organization

An admin planning shared Claude Code configuration has to decide which variables to set centrally and which to leave to teams and individuals. All of the files below hold variables under an `env` key.

**Audience.** Managed settings are deployed by an admin and reach everyone in the organization. A repository's `.claude/settings.json` is checked into source control and covers all people working in that project. Each person's `~/.claude/settings.json` follows that person into every project.

**Conflicts between files.** Settings precedence decides which `env` value applies, so a managed entry overrides the same variable in user or project settings. A variable that teams should tune for themselves is best left out of managed settings.

**What repositories can't set.** Some variables are off limits to project and local settings, among them `CLAUDE_CONFIG_DIR` and the OpenTelemetry exporter variables. Certain OpenTelemetry off values still apply from those files. A plan to configure exporters through a checked-in project file won't work.

**Paths.** No shell processes `env` values, so `$HOME` and `~` arrive unexpanded. Path variables require absolute paths, as in `"CLAUDE_CONFIG_DIR": "/home/you/.claude-work"`. A path naming one person's home directory suits a shared file poorly.

**Flags and commands.** Setting a variable doesn't always fix the behavior, because its interaction with CLI flags and in-session commands varies per feature:

| Variable | Flag and command | Which prevails |
| :- | :- | :- |
| `ANTHROPIC_MODEL` | `--model`, `/model` | The flag or command |
| `CLAUDE_CODE_EFFORT_LEVEL` | `--effort`, `/effort` | The variable |